Four required parts and one optional part make up this Claude Console procedure. The optional one, a policy for new workspaces, comes fourth. Ahead of it, an organization gets access, adds its storage buckets and encryption keys as cloud resources, and enables the feature on a workspace; a check of the setup closes the sequence. The procedure configures Enterprise Frontier Safeguards (EFS) on Claude Platform, a beta made available under the customer's Anthropic agreement, for example the Service Specific Terms, the Commercial Terms of Service and the Internal use only terms.